Feedback tied to particular files and lines is the output that the plugin-dev plugin's general code review example asks of Claude. The prompt has Claude look for bugs or logic errors, edge cases not handled and performance concerns; check that design patterns are used correctly, error handling is present and documentation is adequate; and judge overall code quality. It lists its tools as `allowed-tools: Read, Bash(git:*)`. This Claude Code slash command lives at `.claude/commands/review.md` and runs as `/review`, the first example in the command-development skill of anthropics/claude-plugins-official.